At a regional bus operator, an agent maintains timetable exports. The developer plans an escalation queue: whenever the platform blocks an action, the job would freeze until a supervisor signs off and releases it.

That design does not match how Claude Managed Agents treats a high-risk denial under the `auto` permission policy, where the server evaluates each tool call. The denial is final for that call. The tool does not run, and a `user.tool_confirmation` sent to override it is rejected with a 400, because confirmations are valid only for events whose `evaluated_permission` is `"ask"`. Nothing freezes either: the agent gets an error tool result and the session keeps running, neither paused nor ended.

To let a supervisor decide about a tool's calls, the developer sets that tool's `permission_policy` to `{"type": "always_ask"}`, which pauses until the client confirms.